Anthropic's Compliance API exposes its Activity Feed at `GET https://api.anthropic.com/v1/compliance/activities`. Calling it returns the organization's recorded events in reverse chronological order, so the most recent one comes first. The feed covers six areas: authentication, chat, file, project, administrative, and platform activity. Each entry carries an activity type, and hundreds of distinct types exist. Two examples are `claude_chat_created`, for a newly created chat, and `claude_file_uploaded`, for an uploaded file.